**A conversation about a noisy change feed for Claude Tag settings**

Two engineers at a Claude Enterprise organization were reviewing a Python job built on the Claude Tag API, the beta API (header `experimental-claude-tag-2026-10-21`) for Claude Tag settings in Slack channels and workspaces. The job authenticates with the Enterprise Admin API key in `ANTHROPIC_API_KEY` and reads two kinds of object:

```python
client = anthropic.Anthropic()

channel = client.beta.organization.claude_tag.slack_channels.retrieve(
    "slch_011CZkZmRt4vNq8sHbYw2KdX"
)
print(channel.settings.enabled)

workspace = client.beta.organization.claude_tag.slack_workspaces.retrieve(
    "slws_011CZkZnWa7xPc3uJfZe5LgT"
)
print(workspace.settings.instructions)
```

**Ines:** Where do those IDs come from?

**Tomas:** From lookups by Slack ID. The channel call takes the `slch_` ID and returns the channel's stored values. The workspace call takes the `slws_` ID.

**Ines:** The feed announced "settings changed" for a channel whose settings look identical.

**Tomas:** I post whenever the channel's `updated_at` is later than before. It moves for a setting change made through the API, in claude.ai or in Slack.

**Ines:** It can also move for a change that no response shows. A later timestamp tells you to read the channel again. Compare the new read with the old one before posting.

**Tomas:** Fine. At least an unchanged timestamp lets me skip the channel.

**Ines:** With two exceptions. Attaching a Claude Tag Bundle to a channel, or detaching it, doesn't move `updated_at` by itself. For those, check where the Bundle is attached.

**Tomas:** And the second?

**Ines:** Reply mode. If a channel is shared across workspaces of an Enterprise Grid and a person changes its reply mode, the timestamp might stay the same.